**Q: How can I tell whether a Claude workspace counts as Zero Data Retention under EFS or is just using Enterprise Data Controls?**

Look at where the Sealed Safety Data is stored, because that is the main difference. Enterprise Frontier Safeguards (EFS, in beta) writes it to storage that your organization owns, which is why EFS is Zero Data Retention (ZDR).

A workspace with Enterprise Data Controls remains on Anthropic-managed storage. There, Anthropic stores encrypted copies of the workspace's prompts and responses. Encrypted copies are still stored copies, so a workspace on Anthropic-managed storage is not on EFS.